Something in Rosa's development setup keeps restarting her local database while Claude Code is open. She has been scrolling back through terminal output to find the culprit and would rather have a single log of the commands being launched.

`CLAUDE_CODE_SHELL_PREFIX` fits this job. It is a command prefix that wraps the shell commands Claude Code spawns, which makes it useful for logging or auditing. It covers Bash tool calls, hook commands, status line commands, and the startup commands of stdio MCP servers.

```bash
export CLAUDE_CODE_SHELL_PREFIX="/path/to/logger.sh"
claude
```

Her `logger.sh` receives each command line as one argument in `$1` and must re-evaluate it with a shell, for example `exec bash -c "$1"`. The log has two gaps: PowerShell hooks and exec-form hooks run without the prefix.